**`http` to `https` on the same host loses the key in Ruby**

A redirect that changes only the scheme, from `http` to `https` on one host, is treated as a move to another origin by the Anthropic Ruby SDK. On any redirect to another origin, the follow-up request goes out with one header removed. With Claude API version `2026-10-21`, that header happens to be the one holding the API key, which earlier went in `X-Api-Key`. The redirected request therefore carries no key, because the removed header is `Authorization`.